**Steps for 1099 prep in the tax-season-organizer skill's example?**

There are four in the year-end 1099 worked example for tax year 2024, which belongs to the tax-season-organizer skill in Anthropic's Small Business plugin:

1. Pull contractor payments from all sources. In the example, QuickBooks and PayPal supply the data.
2. Aggregate and deduplicate the payments so that each payee has one total.
3. Apply the USD 600 threshold and check whether each payee has a W-9, the IRS form collected from a contractor, on file.
4. Deliver a 1099 prep list to the business owner.

The list produced in the last step is marked for review by the owner's accountant and is not tax advice.